# Reply to a proposal: "deny everything that comes from a phone"

Hi Marta,

Thanks for the draft rule for our Inference hooks server, the AI security server that returns verdicts for our Claude Enterprise organization. You suggested denying any frame where `source.client` is `"mobile"` and counting that as a control. Here is why I don't think it holds up.

First, `"mobile"` covers apps on phones and tablets only. Someone in a phone's browser shows up as `"web"`. The other known values are `"desktop"`, `"cli"` and `"ide"`, and if a new one appears we are meant to treat it as `null`.

Second, the field can be `null` or missing for any app, including a mobile one. It can also be `null` or missing for connection tests, scripts and scheduled runs. That state means the app is unknown or fits none of the listed kinds, so we need an explicit default policy for it.

Third, a person can control a session on their computer from a phone, and the frame can then say `"cli"`. On prompt and tool call frames the value normally reflects the app that sent the latest user message; on a file frame it reflects the app that uploaded the file.

Most importantly, both `source.client` and `source.application` can depend on what the app reports about itself, and Anthropic doesn't verify those reports. They are advisory routing metadata, and a security-critical decision shouldn't rest on them alone.

I'm happy to use the client value as one input for routing, next to checks on the transcript content.

Devin